`--ax-screen-reader` mode in Claude Code gained announcements of deleted text in version 2.1.218, released July 22, 2026. When a user deleted a word or a line, the removed text was announced through the screen reader. The shortcuts covered were `Option+Delete`, `Ctrl+W`, `Cmd+Backspace`, `Ctrl+U` and `Ctrl+K`.